**Hints while the clock is ticking**

An escape-room company uses Claude in two places. One gives live hints to players racing a sixty-minute timer, and the other writes an overnight summary of bookings. Only the hints draw complaints about waiting.

The wait is latency, the delay between submitting a prompt and receiving the generated output. Low latency is crucial for real-time applications, chatbots and interactive experiences, which describes the hint screen far better than the overnight report.

Several factors can affect it: model size, hardware capabilities, network conditions, and the complexity of both the prompt and the generated response. The developer can go through them in turn, checking the network in the basement rooms, reviewing how elaborate the hint prompt has become, asking whether hints need to be so long, and considering the size of the model in use.